**Q: Recommended `max_tokens` for an agent on the Claude API?**

Use 64,000 for agentic work. Go to 128,000, the maximum, when a single cut-off attempt would be costly. The parameter caps the length of one response, and billing follows the tokens generated, not the cap.

Responses that large should be streamed. When one ends with `stop_reason: max_tokens`, treat it as a failure. In Anthropic's internal repository-task benchmark, with each model at its default Messages API effort and one run per setting, a 64,000 cap ended 0% of Claude Opus 5.5's attempts and 2% of Claude Fable 5.2's. At 128,000, neither model had an attempt cut off. For cost control, lower effort, a setting the model can see.